**Deciding how much to invest in a Beta MCP extension**

Before building heavily on a Beta Model Context Protocol (MCP) extension, an implementer should know which of two exits to expect. If the feature ends up in Core, core protocol revisions will define it and peers will eventually cease advertising its identifier. If it ends up Stable, it continues as an extension. Each Beta extension declares which it aims for, though the declaration can change as evidence from Beta comes in. SEP-3392, created 2026-09-25, calls this non-binding declaration the intended destination.